**I'm new to this and a bit nervous. Will Claude ask me before it touches my Microsoft 365 mail and files?**

For reading, no: by default, Claude searches and reads without asking once the Microsoft 365 connector is connected. For changes, it depends on your settings, and in some of them, such as **Auto**, Claude can send mail and change files without asking first.

To approve each change yourself, check three things before you request one:

* **Permission mode**, if your message box has it: select **Manual**.
* The connector's **Tool permissions**: select **Needs approval** for the tools that make changes.
* **Scheduled tasks**: each has its own approval mode, so select **Manual** for any task that uses Microsoft 365.